The CA certificate file for an MCP tunnel in Claude Enterprise is the file that you upload when you use your own certificate authority (CA). It has three format rules: the encoding is PEM, the file holds one certificate, and the size is at most 8 kB. A file with several certificates in it doesn't meet the requirement.